**Why are subagent text previews missing from the session stream?**

A client turns on previews for the session-level stream of a Claude Managed Agents multiagent session (beta) and sees no partial text from any subagent. That is expected: a connection previews just the thread it reads, and child thread previews are never carried on the session-level stream. To see a subagent's words as they are generated, connect to `/v1/sessions/{session_id}/threads/{thread_id}/stream` for its thread and pass `event_deltas[]`, the same parameter the session-level stream takes.